`/design consent`, `/design revoke`, and `/design-login` are former Claude Code commands. All three were removed in v2.1.349, because standalone Claude Design at claude.ai/design has closed. The `/design-sync` skill, which publishes a repo's React design system to claude.ai, no longer needs them. On versions earlier than v2.1.349, run `/design-login` if `/design-sync` asks for it.